A shipping weight shows up in the extracted JSON, yet the order note sent to the Claude API never mentioned one. With structured outputs (responses constrained to a JSON schema) on models such as `claude-sonnet-5-6`, the likely explanation is a property that had to be filled and couldn't be `null`. Leave `weight` required, and change its definition so that `null` is an accepted value for notes that state no weight.